Windsor.ai for Paid Media, a Claude marketplace plugin, includes skills that each analyze and manage one ad platform through Windsor.ai. The `amazon-ads` skill covers Sponsored Products, Sponsored Brands and Sponsored Display. The `chatgpt-ads` skill covers ChatGPT Ads, also called OpenAI Ads. Meta Ads on Facebook and Instagram placements fall under `facebook-ads`. Microsoft Advertising, or Bing Ads, falls under `microsoft-ads`. The plugin also includes `google-ads` for Google Ads and `linkedin-ads` for LinkedIn Ads.